Adaptive thinking is active by default on Claude Haiku 5.5, including for Messages API requests that have no `thinking` field. It stays on unless the request turns it off:

```json
"thinking": { "type": "disabled" }
```

With it on, thinking blocks can come first in a response. Code should pick content blocks by their `type` field and not by where they sit in the list. When returning tool results, send the `thinking` blocks back without modifying them.